**Reviewer here. Diffs from Claude Opus 4.6 are triple the size of the ticket: config options, type hints on untouched functions. What wording reins that in?**

Borrow the scope and documentation rules from Anthropic's sample prompt against overengineering, which targets a tendency of Claude Opus 4.5 and Claude Opus 4.6:

```text
- Scope: Don't add features, refactor code, or make "improvements" beyond what was
asked. A bug fix doesn't need surrounding code cleaned up. A simple feature doesn't need
extra configurability.

- Documentation: Don't add docstrings, comments, or type annotations to code you didn't
change. Only add comments where the logic isn't self-evident.
```

The scope rule addresses those config options along with unrequested refactors. The documentation rule covers the type hints on code Claude didn't change. Comments remain allowed, but only where the logic needs explaining.